Before every send, a concert venue's booking tool polls its agent's status and delays the message unless the agent is resting. The developer wants to know which statuses actually call for holding back.

In Claude Managed Agents there are only two. One is `stop_reason: requires_action`, when a call is waiting on the client. The other is `budget_reached`, when the session is paused at its budget. In these states the session accepts only settle events: `user.tool_confirmation`, `user.tool_result`, `user.custom_tool_result` and `user.interrupt`. A `user.message` gets a 400, although with async tools a session waiting on the client usually accepts one.

In any other status, the tool can call `client.beta.sessions.events.send()` whenever it likes, and the server queues the events and processes them in order. The polling can shrink to watching for those two stop reasons.